# Worked Example: Matching a Surf Trip to the Supersurf Plugin

A traveler is planning a few days on the coast and wants help from Claude. She is new to surfing and finds Supersurf, a plugin in the Claude marketplace.

**Step 1: She checks who stands behind it.** Supersurf shows the developer tier Verified. In the marketplace, a Verified plugin is one whose developer has had its identity verified by Anthropic. The developer here is system operator.

**Step 2: She reads what the plugin contains.** There are two items. The first is the Supersurf connector, whose connection goes to `mcp.supersurf.app`. The second is `supersurf-forecast`.

**Step 3: She compares her questions with the description of `supersurf-forecast`.** That component tells Claude to answer, from Supersurf's forecasts, where and when to surf, what a spot's forecast and tides are, and which surf schools are near the spot. It is intended for moments when someone asks where or when to surf, or how the waves or wind look at a spot. Her questions line up as follows:

- "Where should I surf on this trip?" is a where question.
- "Which day is best to go?" is a when question.
- "How does the wind look at this spot?" concerns wind at a spot.
- "What are the tides there?" asks for a spot's tides.
- "Are there surf schools close by?" asks for the schools near a spot.

All five fall within what `supersurf-forecast` is described as answering.